**Passing strings between C# and native C++ in a wrapper**

Text crossing a C++/CLI wrapper needs converting each way, because C# supplies a managed `String^` while the native library works with wide strings. For values coming back as `const wchar_t*`, the Zoom plugin's Video SDK Windows UI guide (Anthropic's knowledge-work-plugins repository) builds a managed string and yields `nullptr` for a null result:

```cpp
const wchar_t* result = m_pNative->getResult();
return result ? gcnew String(result) : nullptr;
```

Values going in become a `std::wstring`. With `#include <msclr\marshal_cppstd.h>` in place for string conversion, the call that does this is `msclr::interop::marshal_as<std::wstring>(param)`.